A `tool_result` with `is_error: true` is the answer to a Claude API tool call that lost a race. This happens when an application runs the calls from one response concurrently and one fails because its prerequisite had not completed. The result's content should be the natural error message, the one that the failure itself produced. Claude then reissues that call on its next turn. Computer use and browser use batches are not run concurrently, since those tools require sequential execution.